After a company's brand materials have been discovered and guidelines have been generated from them, those guidelines are picked up automatically by the part of the plugin that enforces brand voice. This link between discovery and enforcement depends on the guidelines existing first. It is stated in the `discover-brand` skill of the Brand Voice plugin, under the label Brand Voice Enforcement.